A nurse taking her first real holiday in two years has saved dozens of screenshots of restaurants and sights on her phone, and she dreads standing on a street corner scrolling through them. Claude fits this need because it can build a day-by-day travel itinerary meant for use during the trip itself. The plan is formatted for mobile and includes realistic timing, navigation tips, addresses that work with map apps, and alternatives for when a first choice is full. Claude Academy lists it as a personal task of about 15 minutes. She tells Claude her destination, trip length and specific interests, and asks it to search the web for current recommendations. Web search should be enabled; the new Claude experience has no toggle, and Claude searches when it helps. She ends up with one document for deciding what to do next while on the move.